**How do I see which Claude model IDs I can actually call from my AWS region on Amazon Bedrock?**

Run this AWS CLI command, swapping `us-west-2` for the region you call from:

```bash
aws bedrock list-inference-profiles --region us-west-2
```

It prints the inference profile IDs that you can call from that region. An inference profile ID is a routing prefix, a period, and the base model ID. For example, `global.anthropic.claude-opus-5-6` calls Claude Opus 5.6. That's the form you normally pass as the model on Bedrock's `bedrock-runtime` endpoint, since in most AWS regions a request with an unprefixed base model ID fails with an HTTP 400 error.